**`ConversationHistory` and `get_turns()`**

`ConversationHistory` is a Python helper class defined in the Claude Cookbook prompt caching tutorial (August 14, 2024) for the Claude API. It saves each turn as `{"role": ..., "content": [{"type": "text", "text": content}]}` with no `cache_control`, the prompt caching marker. Its `get_turns()` method iterates backward, outputs a copy of the last user turn with an ephemeral marker, and returns everything in the original order.

```python
def get_turns(self):
    result = []
    user_turns_processed = 0
    for turn in reversed(self.turns):
        if turn["role"] == "user" and user_turns_processed < 1:
            result.append(
                {
                    "role": "user",
                    "content": [
                        {
                            "type": "text",
                            "text": turn["content"][0]["text"],
                            "cache_control": {"type": "ephemeral"},
                        }
                    ],
                }
            )
            user_turns_processed += 1
        else:
            result.append(turn)
    return list(reversed(result))
```